Called into a meeting halfway through a refactor, Gabriel leaves his Claude Code cloud session open in a browser tab. He wonders what will become of the machine and the edited files while nothing is happening.

In Anthropic-hosted environments, a session's VM pauses after a few minutes without activity, with its files saved. A paused VM isn't kept indefinitely, though: it can later be reclaimed.

One exception matters for organizations. A paused VM in a personal environment can't restart if the organization turned off personal environments. If Gabriel's session runs in a personal environment and his company makes that change, the paused VM won't resume. Cloud sessions come with Pro, Max, Ultra, and Team plans, and with Enterprise seats that include Claude Code.